# Questions and Answers on the Advanced Plugin Example

**What is it?** The "Advanced Plugin Example" is the file `examples/advanced-plugin.md` in the plugin-structure skill of the plugin-dev plugin, in Anthropic's GitHub repository anthropics/claude-plugins-official. It illustrates a complex, enterprise-grade Claude Code plugin with MCP integration and advanced organization, using a made-up sample named enterprise-devops.

**Where is the manifest, and where is everything else?** The manifest is `.claude-plugin/plugin.json`. The `.mcp.json` file and the `commands/`, `agents/`, `skills/`, `hooks/`, `servers/`, `lib/` and `config/` directories are all at the plugin root.

**What metadata does the manifest show?** It has `name`, `version`, `description`, `homepage`, `license` and a `keywords` array. Two fields are objects: `author` has `name`, `email` and `url`, and `repository` has `url` and a `type` such as "git".

**What do `servers/`, `lib/` and `config/` hold?** The plugin's own MCP server code, for Kubernetes, Terraform and GitHub Actions, is in `servers/`. Shared code is in `lib/`, under `core/`, `integrations/` and `utils/`. JSON settings for each environment are in `config/environments/`, and YAML templates are in `config/templates/`.

**How does `.mcp.json` find the bundled server scripts?** It uses the portable `${CLAUDE_PLUGIN_ROOT}` variable at the start of each path:

```json
"args": ["${CLAUDE_PLUGIN_ROOT}/servers/kubernetes-mcp/index.js"]
```

**What does a command file look like?** The sample `commands/ci/build.md` begins with YAML frontmatter containing `name: build` and a `description`. Its Markdown body sets out four steps in order: Validation of prerequisites, Trigger of the build by way of the github-actions MCP server, Monitor of progress, and Report of results.